**Q: Clicked delete on the storage destination for our old EFS bucket, and it now says "Deleting". Can I cut Anthropic off from S3 yet, and how?**

Not yet. **Deleting** means Anthropic is still finishing the delete. Under Enterprise Frontier Safeguards (EFS, in beta), you remove Anthropic's access only after that delete completes, or when your Anthropic account team tells you to proceed.

The removal itself happens on the AWS side: you take away the Amazon S3 bucket's IAM roles with the same tool that made them. For CloudFormation, that means deleting the bucket's stack. For Terraform, it means the removal command in the header of the bucket's Terraform file. If your own tooling built the roles, delete that bucket's roles.